**Fetching plugin install and invocation numbers from a shell**

To see how much an organization's members install and invoke each plugin, start with an API key that has been given the `read:analytics` scope and store it in `ANTHROPIC_API_KEY`. The key travels in an `Authorization: Bearer` header, next to `anthropic-version: 2026-10-21`.

```bash
curl https://api.anthropic.com/v1/organizations/analytics/plugins \
    -H 'anthropic-version: 2026-10-21' \
    -H "Authorization: Bearer $ANTHROPIC_API_KEY"
```

This minimal request, with no query parameters, reaches the beta Claude API endpoint named Get Plugin Usage.